**A wrapper script that keeps starting an old version**

Rafaela, a platform engineer on Linux, swapped the `claude` command for a small shell script that sets a few variables and then starts one particular build. Weeks later she runs `claude update`, watches a new version install, and still lands in the old one.

This is how Claude Code treats a custom launcher on macOS and Linux. Normally the native installer manages `~/.local/bin/claude` itself, as a symlink pointing into `~/.local/share/claude/versions/`. Once Rafaela put her own script at that path, it survived both background auto-updates and `claude update`. The new builds did arrive under `versions/`, but the version she runs is whichever one her script starts. To use a newer build, she has to make her launcher start it, or restore the symlink so that Claude Code manages the launcher again.